After pointing a shared Python helper at a second URL, a developer at a film distributor gets a `KeyError` on the conversation count. The helper was written for classic Claude projects and now also reads the new projects experience, where a project is one ongoing conversation with a thread for each task.

On the Claude Enterprise Analytics API endpoint `/v1/organizations/analytics/projects`, `project_id` starts with `chan_` instead of `claude_proj_`, and `distinct_session_count` replaces `distinct_conversation_count`. The ID prefix tells the helper which field to read:

```python
def activity_count(row):
    if row["project_id"].startswith("chan_"):
        return row["distinct_session_count"]
    return row["distinct_conversation_count"]
```

The request-building code can be reused, because this endpoint takes the same query parameters as the classic project usage endpoint. The one restriction is that its `project_id` filter takes `chan_` IDs only, so stored `claude_proj_` IDs must go to the classic endpoint.